**Blank preview pane, successful report**

The coordinator gets a full report from a subagent, yet the live preview pane for that subagent stayed blank throughout. If the thread id and the `event_deltas[]` opt-in check out, the worker in this Claude Managed Agents (beta) session may simply have done nothing except report back. An instruction along these lines in its prompt gives the preview something to show: "Write your answer as a normal message in this thread first. Report to the coordinator only after that." The order matters because plain assistant text is previewed, while the report rides `agent.thread_message_sent`, which is not.